**`~/.claude/skills/` and which sessions read it**

`~/.claude/skills/` is the folder for personal Claude Code skills, which load in all your projects on that machine. Cowork sessions don't read it, and neither do Claude Code cloud sessions, including cloud scheduled tasks. Desktop scheduled tasks are different: they run locally on your machine, so they do load the skills in `~/.claude/skills/`. A skill saved only there is usable from a Desktop scheduled task but not from a cloud scheduled task.